Buyer enablement, campaign planning, churn, content, advocacy and customer interviews each have a matching skill in one Claude marketplace plugin: `buyer-enablement-tools`, `campaign-planning`, `churn-reduction`, `content-production`, `customer-advocacy` and `customer-interviews` are among those it includes. Alongside them comes a connector that connects to `mcp.kowalah.com`. Both that connector and the plugin as a whole are named Kowalah.